**Between bundles, memory and the instructions field, I'm losing track. What are all the ways Claude gets told what to do in a Slack channel, and who writes each?**

Claude Tag (Claude in Slack) has four instruction layers:

- **Custom instructions** are standing guidance set per scope (Slack, workspace or channel), in admin settings or, for a channel, through the **Configure** link in a reply footer.
- **Bundle instructions** are written by an Owner or a Claude Tag admin in the **Instructions** section of the bundle's page. They apply wherever the bundle applies.
- **Channel memory** is written by anyone in the channel, by telling Claude to remember something.
- **The task prompt** is the requester's message itself.